Web tools can become active on a self-hosted Claude Managed Agents server simply because an operator added a limit on what agents read. Three settings limit all agents on the server, and adding any of them turns on `web_search` and `web_fetch` too. They are `web_tools.allowed_domains`, `web_tools.blocked_domains` and `web_tools.max_content_tokens`. The operator has to apply the change after adding them, and the two domain settings can't be combined.